A founder is thinking about adding five engineers and is curious what an agent would do first with a one-line request about the effect on the budget. The Chief of Staff Agent in Anthropic's claude-cookbooks repository illustrates its expected communication flow with that case. The user sends this slash command, a request that begins with a `/` and a command name:

```
/budget-impact hiring 5 engineers
```

According to the sequence diagram in the example's `flow_diagram.md`, the Chief of Staff first expands the slash command, a step it performs on its own. Next it delegates the financial analysis to the Task tool, which is how it reaches its subagents, the secondary agents that take on delegated work. The Task tool then asks the Financial Analyst subagent to "Analyze hiring impact". The hiring analysis is therefore assigned to the Financial Analyst, with the Chief of Staff handing it over through the Task tool.